**Code review: porting a tool-result edit from Python to TypeScript**

This change moves a document search agent from Anthropic's Python SDK to the TypeScript SDK. Both versions use the beta tool runner, which executes tools when Claude requests them. Both edit tool results before they return to Claude, adding `cache_control` so that prompt caching covers those results. The same technique can also transform tool output.

The Python original, given a `runner` from `client.beta.messages.tool_runner(...)`:

```python
for message in runner:
    tool_response = None
    if message.stop_reason == "tool_use":
        tool_response = runner.generate_tool_call_response()

    if tool_response is not None:
        for block in tool_response["content"]:
            if block["type"] == "tool_result":
                block["cache_control"] = {"type": "ephemeral"}
        runner.append_messages(message, tool_response)
```

The TypeScript port, given a `runner` from `client.beta.messages.toolRunner(...)`:

```typescript
for await (const message of runner) {
  const toolResultMessage =
    message.stop_reason === "tool_use" ? await runner.generateToolResponse() : null;

  if (toolResultMessage && typeof toolResultMessage.content !== "string") {
    for (const block of toolResultMessage.content) {
      if (block.type === "tool_result") {
        block.cache_control = { type: "ephemeral" };
      }
    }
  }
}
```

**Comment 1: the missing append is correct.** Python passes the assistant message and the edited response to `append_messages()`, which keeps the runner from appending the original result automatically. TypeScript needs no `pushMessages` call. Its runner caches the tool response and appends that object, along with the assistant message, so in-place changes carry through.

**Comment 2: keep the string check.** The Python response is a dict shaped `{"role": "user", "content": [...]}`. The TypeScript code confirms that `content` is not a string before looping over its blocks.

**Comment 3: the stop-reason guard matches.** Each version requests tool results only when the stop reason is `tool_use`, and each edits only blocks of type `tool_result`.

Approved.